An analyst at a shipping broker, Henrike, runs long sessions in her Claude app. She has heard that Google's access credentials last only a short time, so she set herself a reminder to log in again before they run out.

Her app, Claude Desktop on 3P with Google Cloud's Agent Platform (formerly Vertex AI), takes care of that step under in-app Google sign-in. Two tokens are involved. The refresh token, obtained when she signed in, stays in the app. For each session, Claude Desktop exchanges it at Google for a short-lived access token and gives the session that access token, then renews it in the background.

Henrike's reminder isn't needed for access tokens. The refresh token itself can still be revoked or expire, for example under a short Google Cloud session length policy, and then the app shows a **Sign in again** prompt.